`localizedDescription` holds the Claude API's message for errors whose type Claude for Foundation Models (beta, Swift, OS 27 betas) does not make public, such as an invalid request or a permission error. A general `catch`, placed last, receives them. Authentication failures have public cases: `ClaudeError.missingCredential`, or `ClaudeError.attestationFailed` with App Attest.

```swift
do {
  let response = try await session.respond(to: prompt)
  print(response.content)
} catch ClaudeError.missingCredential {
  // Prompt for a Developer API key.
} catch let error as LanguageModelError {
  // Framework-shaped errors.
} catch {
  print(error.localizedDescription)
}
```